Tool runs and approval prompts in a Claude Managed Agents client need a way to be stopped midway. The TypeScript reference custom tool loop provides one by passing an `AbortSignal` into the developer's own functions, which are expected to quit once it aborts. Where the simple streaming example calls `callTool(name, input)` and `approvedByUser(name, input)`, the reference loop adds `signal`:

```typescript
async function run(call: ToolCall, signal: AbortSignal) {
  const text = await callTool(call.name, call.input, signal);
  // ...send the result
}
```

`ToolCall` is the loop's union type of tool use events.